**Where do I track Claude API beta changes, and who helps in production?**

*We've just shipped a product that relies on a Claude API beta feature, enabled with the `anthropic-beta` header. Where should I watch for changes to it, and where do I go if something breaks for live users?*

Those are two different places. Updates to beta features are published in the release notes, so follow those to keep up with the beta you depend on. This matters because Claude API betas are experimental: they may have breaking changes with notice, be deprecated or removed, carry different rate limits or pricing, or be unavailable in some regions. For a production issue, contact Anthropic support at https://support.claude.com/.